In a live-ops console for a mobile game, an agent drafts balance changes and sometimes pauses to ask a second model for guidance. Designers want a "skip the second opinion" button that leaves the draft in progress, and the developer also worries that an error in that side call could kill the job.

Claude Managed Agents (beta) covers both cases. The second model is an advisor, and each consultation runs in its own platform-spawned thread named `anthropic.advisor`. To abandon one, the client sends a `user.interrupt` event that carries the advisor thread's `session_thread_id`. An abandoned consultation never fails the agent's turn, and neither does a consultation that fails on its own. In both cases the agent continues after a generic notice.

The button must include the `session_thread_id`. A `user.interrupt` without it is session-level and halts every thread, the primary included.